**Analyzing sequencing data with nf-core pipelines through Claude**

A researcher holding RNA-seq, WGS/WES or ATAC-seq data, whether as FASTQ files on disk or as a public GEO/SRA dataset, can have it processed by an nf-core pipeline (rnaseq, sarek or atacseq). Requests that mention variant calling, gene expression, differential expression, GEO reanalysis, FASTQ analysis, samplesheet creation, Nextflow, nf-core, or a GSE, GSM or SRR accession are the listed triggers. The skill that responds to them is `nextflow-development`, which belongs to the Bio-Research plugin in the GitHub repository anthropics/knowledge-work-plugins.